`output_config` carries a dict-form JSON schema in the `anthropic` Python SDK 1.x, under its `"format"` key. The same dict used to go in `output_format={...}` on 0.x. Where a call already passes `output_config` for another setting such as `effort`, the `"format"` entry is added to that existing dict.

```python
# Before
client.beta.messages.create(..., output_format={"type": "json_schema", "schema": Order.model_json_schema()})

# After
client.beta.messages.create(..., output_config={"format": {"type": "json_schema", "schema": Order.model_json_schema()}})
```

In this example `Order` is a Pydantic model that supplies the schema.